An IT administrator rolling out the Claude desktop app keeps getting the same question from finance, legal and engineering staff: which part of the app should I use? She wants a short rule for the welcome email.

The Claude desktop app offers three modes, each built for a different shape of work:

- **Chat** is for thinking with Claude: turn-by-turn dialogue, quick exchanges, brainstorming and exploratory thinking, one tool at a time.
- **Cowork** (Claude Cowork) is for delegating to Claude: it reaches across many tools, sustains work over time and produces finished outputs.
- **Code** (Claude Code) is for building software with Claude, inside a codebase with terminal and git access.

Most knowledge workers will live in Chat and Cowork and use them for very different things. Her finance and legal colleagues fit that pattern, while the engineers writing and shipping software should reach for Code.